**Why Code Review's answer doesn't count yet on a fork**

When a pull request arrives from a fork, neither Code Review's answer nor a custom classifier's answer counts toward the **Claude Approvals** check at first. They stay uncounted until a person with write access to the repository, a maintainer, has read the change and stood behind a commit by posting a comment command. Claude Approvals calls this step vouching for a commit. A rerun comment from a GitHub App's bot account starts an evaluation but doesn't vouch for a fork's commit.